Tickets at a bicycle-repair chain sometimes stall. The shop's agent asks the chain's backend whether a part is in stock, and the backend replies only after a pushed notice says the agent is waiting. For some lookups that notice never arrives.

The backend depends on `session.status_idled`, a webhook in Claude Managed Agents (beta, header `managed-agents-2026-04-01`). It fires when the agent awaits input, for example a tool permission approval or a new user message. It is not a dependable signal for every pending tool call. With async tools, a call can wait for your answer while the session keeps the status `running`, so the webhook might not fire for that call.

The fix is to read the session's event stream and answer async tool calls as they arrive there. The webhook remains useful for the approval and new-message cases.